# Worked example: why a one-line `claude -p` call keeps running

A developer starts Claude Code in non-interactive mode with the default `text` output:

```bash
claude -p "Run the test suite in the background and report the result" \
  --allowedTools "Bash"
```

Suppose Claude launches the suite as a background command from the main conversation and ends its turn.

**After the first turn.** Claude is done and stdin has closed, yet the process remains alive. A `claude -p` run can wait at this point for background work that Claude started, which includes background commands, subagents and workflows, Monitor watches, and pending `/loop` wakeups.

**At minute ten.** Suppose the suite is still running and has not reached its time limit. The default 10-minute cap on background work doesn't end the wait here, because the command came from the main conversation. The same rule covers a dev server or a watch build.

**When the command ends.** The wait is over once the command exits or hits its time limit, and Claude takes one further turn with the outcome.

**What prints.** Text output shows the result of each turn, so the developer sees both. A Claude Code version earlier than v2.1.295 would have printed only the last one.

**Variation with a Monitor watch.** Had Claude started a Monitor watch, the timing would differ. Claude responds to the watch's reports during the wait, and the wait ends at the watch's timeout or the 10-minute cap, whichever is earlier. The default timeout is five minutes after Claude starts the watch.